# How to read an eligibility list version with curl on the Claude API

This procedure retrieves one version of an eligibility list, which is a set of organizations that Anthropic has determined meet the definition in one of its policies. It uses Get Eligibility List, a beta endpoint of the Claude API.

**1. Confirm access.** The endpoint is open only to platforms that Anthropic has approved for this. A platform without that approval cannot call it.

**2. Have the version ID ready.** The route is `GET /v1/user_profiles/eligibility_lists/{eligibility_list_id}`, and `eligibility_list_id` is its only path parameter. The value is a string that starts with `elst_`, and it identifies the version to read. Store it in the shell variable `ELIGIBILITY_LIST_ID`, and keep your key in `ANTHROPIC_API_KEY`.

**3. Choose the headers.** Three optional headers are accepted: `anthropic-version` (a string), `anthropic-beta` (an array of AnthropicBeta values) and `anthropic-workspace-id` (a string). The request below sets the first to `2026-10-21` and the second to `platform-efs-attestation-2026-11-05`, and it leaves out the third.

**4. Send the request.**

```bash
curl https://api.anthropic.com/v1/user_profiles/eligibility_lists/$ELIGIBILITY_LIST_ID \
    -H 'anthropic-version: 2026-10-21' \
    -H 'anthropic-beta: platform-efs-attestation-2026-11-05' \
    -H "Authorization: Bearer $ANTHROPIC_API_KEY"
```

The API key travels in the `Authorization` header as a bearer token. That header is in double quotes so that the shell expands the variable, while the two fixed headers use single quotes.

**5. Read the result.** A status of 200 comes with a `BetaEligibilityList` object for the version that the ID named. One call returns one version, so reading a second version takes a second request with that version's `elst_` ID.